**How do I mention an @ filename in CLAUDE.md without Claude Code loading the whole file?**

Wrap it in backticks. In CLAUDE.md, the file of persistent instructions for Claude Code, an `@` followed by a path normally imports that file into context. The import parser skips Markdown code spans and fenced code blocks, though, so a path inside either one stays literal text:

```text
`@README.md`   stays as plain text
@README.md     imports the file
```

The same behavior explains a common surprise in the other direction. If you meant to import a file but formatted the path as inline code or placed it in a fenced block, nothing is imported until you move it outside the backticks.